`budget_not_raised` is a rejection reason from Update Session (`POST /v1/sessions/{session_id}`), the beta Managed Agents endpoint of the Claude API. It comes back when a request changes the session's `budget`, its enforced spend ceiling, by lowering `max_list_cost` to a value at or below the list cost the session has already consumed. A value exactly equal to the consumed cost is rejected as well.